**We run two Claude API agents, a changelog drafter and a billing reconciler. Should they share the same thoroughness setting, and what is that setting called?**

The setting is called effort, and it goes inside `output_config`. It moves an agent along the tradeoff between thoroughness and token efficiency, so the two agents can use different values. For the changelog drafter, try `medium`, which is often a favorable balance. If a wrong reconciliation costs you more than the extra tokens would, give that agent `max`, the value meant for work where correctness matters more than cost. Confirm that your model supports effort first.

```
// changelog drafter
output_config: {effort: "medium"}

// billing reconciler
output_config: {effort: "max"}
```